## `digest` in a file argument

`digest` is the field of an MCP file argument that carries the SHA-256 of the file's bytes, encoded in base64url with no padding. Claude sends it when it uploads a file to a connector tool through the experimental `io.modelcontextprotocol/files` extension:

```json
"digest": {
  "algorithm": "sha-256",
  "value": "uU0nuZNNPgilLlLX2n2r-sSE7-N6U4D6ZVe-_rYh2sU"
}
```

Rely on it only after the server has verified it. The same caution covers the whole argument: no field should be assumed correct.